A transform modernization, in Anthropic's guide "How to prepare for AI-driven code modernization projects," is a cross-stack rewrite that keeps behavior fixed. COBOL to Java is the example given. The guide says to choose a transform when the stack is the problem to resolve and the behavior is trusted. Its target, or end state, includes everything needed for an uplift (a same-stack version bump, whose target is a runtime version and package set), plus the language, frameworks and architectural conventions the new code must follow.